**Fast mode doesn't automatically follow a retry**

A request built for fast mode on one Claude model needs a check before you resend it yourself to a different model after a refusal. The deciding question is whether you have fast mode on the fallback model. If you do, the field can remain. If you don't, the retry should go out with it removed. The field in question is `speed`, set to `"fast"`.